The countdown behind a task budget (Claude API beta, header `task-budgets-2026-03-13`) is a marker that the server injects throughout the conversation. It shows the tokens left in the current agentic loop, and it updates as a model such as claude-opus-5-6 produces thinking, tool calls and output and as it processes tool results. The marker is visible to the model alone. API responses contain no remaining-budget field, `usage` holds no `task_budget` information, and the SDK offers no accessor for the value.